`Executed on` is a line in the `Tab Context` footer, the tab summary that the Claude API appends to browser use tool (`browser_toolset_20260801`) results holding both text and a `browser_state` block. The line names the tab on which the call ran. When the call's input includes a `tab_id`, that identifier is used. When the input has none, the API names the active tab, meaning the entry marked `"active": true`.

```text
- Executed on tab_id: tab-1
```